**Reinstalling Claude for M365**

Claude for M365 keeps its stored data, such as chat history, when the same add-in is uninstalled and then reinstalled. The data sits in browser storage tied to the address the add-in is served from, `https://pivot.claude.ai`, rather than to the installation. After the reinstall, the add-in opens that address again on the same device and finds the same store.